**Q: We call Claude through both Microsoft Foundry and the Claude API. Do I need a separate model-switch lookup for each? And is checking the most recent model enough?**

One lookup covers both, because whether a switch keeps the reasoning in thinking blocks is the same on every platform. It depends on the pair: the model that wrote the block and the model you move to.

Checking only the latest model isn't enough. Check every model in the history against the target. Suppose a conversation has turns from Claude Fable 5.1 and Claude Haiku 5.5 and now moves to Claude Opus 5.6. Opus 5.6 reads the Haiku 5.5 blocks but not the Fable 5.1 ones.

Moving one conversation between platforms is a separate question, since blocks from some models work only in the account that produced them or a linked one.